The summary line for a theatre's prop-inventory instructions has gone through two bad drafts. The first was left blank. The second pasted in 1,500 characters wrapped in angle-bracket markup and never said which requests it was meant for.

That line is the `description` field in the YAML frontmatter of `SKILL.md`, the main file of an Agent Skill on Claude Platform. It must be non-empty, which rules out draft one. It can hold at most 1,024 characters and cannot contain XML tags, so draft two fails twice. It should also cover two things: what the Skill does and when to use it. A version that meets every requirement:

```yaml
description: Tracks stage props and their storage locations. Use when a crew member asks where a prop is kept or logs a returned item.
```